# Mounting memory stores and pinning commits in an `anthropic_beta_deployment`

In the Anthropic Terraform provider, which is in public beta, the `anthropic_beta_deployment` resource describes a deployment: a configured instance of an agent, bound to an environment, credentials, initial events and an optional schedule. Its `resources` schema has nested blocks for files, GitHub repositories and memory stores.

## Memory stores

The `resources.memory_store` block has three attributes, all optional: `access`, `instructions` and `memory_store_id`.

The `memory_store_id` names the store to mount. It has the form `memstore_...`, and the store must belong to the caller's organization and workspace.

Two access modes exist. With `"read_write"`, which applies when `access` is left out, the store is mounted in read-write mode. With `"read_only"`, the store is mounted as a read-only filesystem.

The `instructions` string gives the agent guidance on how to use this store. The guidance is per attachment, it is rendered into the memory section of the system prompt, and it can be at most 4096 characters long.

```terraform
memory_store = {
  memory_store_id = "memstore_..."
  access          = "read_only"
  instructions    = "Look up report formatting conventions here."
}
```

## Repository commits

A `resources.github_repository` block accepts a `checkout` attribute that selects a branch or a commit, and the repository's default branch is used when it is omitted. The `checkout.commit` object has a single optional attribute, `sha`, a String holding the full commit SHA to check out.

```terraform
checkout = {
  commit = { sha = "<full-commit-sha>" }
}
```